`perfmon /rel` is the Windows command that starts Reliability Monitor, the tool that shows a daily timeline of app crashes and hangs. An admin investigating an Office crash or hang from a Claude for M365 session presses Windows+R and runs it:

```text
perfmon /rel
```

The command applies to Windows only, because Reliability Monitor is one of the Windows records.